Server-side fallback, the Claude API beta that retries refused requests on another model, works with tools: a fallback model can call them as the requested model can. One limit applies to streams. A refusal isn't retried while a tool-use block is still open, whether it belongs to a client tool, a server tool or an MCP tool. The refusal is returned, and the open block's input can be cut off. The refusal can still carry a token for the developer's own retry. A non-streaming request without a schema is retried at this point.